# What breaks a cache hit in the commerce-agents reference agents

A request's cacheable prefix runs through the tools, then the system text, then the messages. The commerce-prompt-caching skill in Anthropic's commerce-builder plugin lists the mistakes that change those bytes, and several of them can be grouped by the span they damage.

The tool list and the static system text fail when per-request material enters them. The skill's examples are a name, a cart count, a page, a clock and a request id. The first four are handled by the context message, which the agent renders once per turn, whereas a request id has no place in the prompt at all. The same spans also fail through the way they are built. A set or dict iterated into prompt text or a schema without sorting breaks the hit. So does deciding the membership of `tools[]` per request, which happens when a flag is read on each request instead of once at construction, and so does rebuilding the static text or the tool list inside the turn instead of in the constructor.

The messages span depends on the rolling marker, a breakpoint set on the newest persisted message of the outgoing request only. If the marker is persisted into the stored conversation, the conversation collects one marker per turn. Editing or dropping an earlier message rewrites the span and invalidates signed thinking blocks.

One miss is part of the design. The capped last round is sent with `tool_choice: none`, which misses the messages span only, and the turn loops leave the marker off that round.